The manual pattern for parallel tool use in the Claude API Python SDK has three steps: build one `tool_result` per call, append the assistant turn plus one user message of results, and call the API again with the same `tools`. Below, `response` is the first reply, `tool_uses` lists its `tool_use` blocks, and `result` stands in for each tool's output.

```python
tool_results = []
for tool_use in tool_uses:
    result = "..."  # output of running this call
    tool_results.append(
        {"type": "tool_result", "tool_use_id": tool_use.id, "content": result}
    )

messages.extend(
    [
        {"role": "assistant", "content": response.content},
        {"role": "user", "content": tool_results},
    ]
)

final_response = client.messages.create(
    model="claude-opus-5-6", max_tokens=1024, messages=messages, tools=tools
)
```